**Q: I've gone through the canonical schema for Anthropic's healthcare fraud-detection skill twice and can't find a table for other insurance. How does it know a member is covered by someone else?**

There is no separate table. The skill encodes COB/TPL (coordination of benefits / third-party liability) inside `enrollment`, the table holding one row per contiguous coverage span. The other-coverage record is a second span that meets three conditions: it has the same `bene_id`, its `[effective_from, effective_to]` range overlaps the primary span, and it carries a different `program`. An example is a `medicare` span alongside the payer's `medicaid` span for the same member. That overlapping, different-program span is what detector D21 scans for.